A university research assistant named Diego is writing a small Kotlin server that lets Claude call his lab's data lookups. He needs some record of what the server does while he debugs it, and his habit from other projects is to scatter print statements through the code.

For a Model Context Protocol (MCP) server in Kotlin, the recommended practice is a logging library that writes to stderr or to files. Both destinations keep log output away from standard output (stdout). That separation is essential for a STDIO-based server, which communicates over standard input and output: `println()` writes to stdout by default, and writing there corrupts the JSON-RPC messages and breaks the server.

Diego picks a logging library and confirms that it writes to stderr or a file. Had his server been HTTP-based, standard output logging would also be fine, since it doesn't interfere with HTTP responses.